A product designer joining a hands-on agent exercise is more comfortable clicking through a website than typing commands, and she wonders whether she can keep up. The "Agents that remember" workshop from Code with Claude 2026 gives its steps two ways: through the preview `ant` CLI and through the Console, the web interface at https://platform.claude.com/. Participants are asked to keep the Console open alongside a terminal because they use both throughout. When she creates a session in the Console, at `https://platform.claude.com/workspaces/<workspace>/sessions`, she picks the agent and environment that the bootstrap script made. They are named `cwc-agent` and `cwc-env`. In the CLI versions of the same steps, these appear as the variables `$AGENT` and `$ENV`.